**Q: If nothing contradicts our finding against the supplier, I can leave `evidence_against` out of the claude-for-manufacturing supplier-caused flag, can't I?**

No. In this contract, which carries a quality finding from the `root-cause-capa` skill to `supplier-quote-request`, `evidence_against` is a required list of strings. It may be empty, but the field must be present. The evidence block also requires `evidence_for`, a list in which each item cites its source, and `escape_occurred`, a boolean recording whether nonconforming parts reached a customer. By contrast, `lot_clustering_observed`, which records whether failures clustered by material lot, may be null and is marked "Degrades". The contract explains that passing along only supporting evidence would hand the consumer a confident claim built from a ranked hypothesis.